**`*.modelcontextprotocol.io` in Claude Code cloud environments**

`*.modelcontextprotocol.io` is the single entry in the Model Context Protocol category of the default allowed domains for Claude Code cloud sessions. Sessions can reach it when the cloud environment has **Limited** network access with the **Allow package managers** checkbox checked. That checkbox is checked in a new environment. For organizations with the unified HIPAA configuration applied, a separately documented set of reachable domains applies, so they need to consult that set.